**`prefix_mismatch_behavior` when compaction conditions are not met**

`prefix_mismatch_behavior` decides what happens when a thinking block fails the prefix check, the comparison of past thinking with the conversation that produced it. With Claude API compaction (beta, `compact-2026-09-04`) on preserved-thinking models like `claude-opus-5-6`, a failure can surface in two places. The compaction request checks the thinking blocks it carries, so a changed `system`, changed `tools` or an edited message can fail it. A later request fails in its kept thinking the first time it sends that thinking, although its compaction block is still accepted. The setting needs the `thinking-binding-controls-2026-08-01` beta header.